**How can one Claude Code session learn that another has finished?**

*I run two sessions side by side on my Mac. Does one have to keep pinging the other to see if it's done?*

No polling is needed. Since Claude Code 2.1.236 (August 19, 2026), `SendMessage`, the tool sessions use to message each other, has had a `notify_when_idle` option. With it, a session asks another Claude Code session on the same machine to send back a single notice the next time it goes idle. The request is opt-in, so nothing happens unless it is asked for, and it is one-shot, so you get exactly one notice per request. The release listed it for macOS and Linux.